While reviewing a teammate's pull request, Samir notices odd newline characters and speaker labels inside the text sent to Claude. He is tempted to strip them out as clutter.

They come from the Claude Cookbook recipe "Retrieval-augmented generation using Pinecone" (February 18, 2024), written in Python for the older claude-2.1 model. There, each prompt passed to `client.completions.create` is one string that begins with `\n\nHuman:` and has a closing `\n\nAssistant:` turn. The answer prompt shows the pattern, with `format_results` wrapping the retrieved descriptions in `<search_results>` tags:

```python
def create_answer_prompt(results_list, question):
    return f"""\n\nHuman: {format_results(results_list)} Using the search results provided within the <search_results></search_results> tags, please answer the following question <question>{question}</question>. Do not reference the search results in your answer.\n\nAssistant:"""
```

The recipe's keyword prompt has the same frame, with an opening brace after `Assistant:`. Keeping the labels keeps the code matched to the recipe.